Two help-desk tickets reach Rajesh in one morning, both about signing in to Claude Code. One user sees "couldn't verify your browser". The other sees "Incompatible browser extension or network configuration" and has already removed every extension.

Both messages can trace back to hosts that the office proxy blocks.

The first relates to the hCaptcha check that runs in the sign-in browser. It needs `hcaptcha.com` and `*.hcaptcha.com` for claude.ai and Anthropic Console accounts, and blocking them can produce the "couldn't verify your browser" failure. For claude.ai accounts, the same check also uses `captcha.claudeusercontent.com`, and sign-in can fail if that host is blocked.

The second comes from a Cloudflare browser check that claude.ai can show before a page loads, including during claude.ai account sign-in. With `challenges.cloudflare.com` blocked, the check doesn't finish and shows that message. Rajesh allowlists all four entries.